**What the model receives from `browser_toolset_20260801`**

Declaring `browser_toolset_20260801` in a beta Claude Messages API request causes the model to be served the browser family's tool. The schema of that tool reflects the entry's `configs` field, which holds per-member overrides keyed by member name. Any member that `configs` disables is removed from the schema before the tool is served. In the entry below, `configs` is empty, so no override applies and each member's defaults stand.

```json
{"type": "browser_toolset_20260801", "configs": {}}
```